Standard API pricing is what a developer pays when running Claude Code with a Claude Console account. Work done in that setup uses up API tokens, and the cost follows the ordinary API rates for those tokens. Anyone estimating the expense of Console-based use of Claude Code, Anthropic's coding tool, should therefore look to the standard API price of the tokens consumed.